A second cache write can appear on a resumed turn after a long response. One cause is expiry: the 5-minute cache ran out during the response, so the resuming request has to write the prompt once more. This applies when prompt caching is combined with the Claude API's beta Resumable Messages feature, where the blocks counted as cache reads or cache writes are the complete ones up to a cache breakpoint.